# How to add a member to an RBAC Group with curl

This procedure uses the Add RBAC Group Member endpoint of the Claude API, a beta organization endpoint that is open to Claude Enterprise organizations only.

**1. Collect the two IDs.** You need the ID of the RBAC Group and the ID of the User. Anthropic's example values are `rbac_group_012rppKaSVsmTo6NqRDXQXNF` for the group and `user_01WxYzAbCdEfGhJkMnPqRsTu` for the User, so in that example the group ID begins with `rbac_group_` and the User ID begins with `user_`.

**2. Set the shell variables.** Put the group ID in `RBAC_GROUP_ID` and your API key in `ANTHROPIC_API_KEY`.

**3. Send the request.**

```bash
curl https://api.anthropic.com/v1/organizations/rbac_groups/$RBAC_GROUP_ID/members \
    -H 'Content-Type: application/json' \
    -H 'anthropic-version: 2026-10-21' \
    -H "Authorization: Bearer $ANTHROPIC_API_KEY" \
    -d '{
          "user_id": "user_01WxYzAbCdEfGhJkMnPqRsTu"
        }'
```

The API key goes out as a bearer token in the `Authorization` header. The `anthropic-version` header is an optional string for this endpoint, and the call above sets it to `2026-10-21`.

**4. Read the response.** An HTTP 200 reply looks like this:

```json
{
  "created_at": "2024-10-30T23:58:27.427722Z",
  "email": "user@example.com",
  "rbac_group_id": "rbac_group_012rppKaSVsmTo6NqRDXQXNF",
  "type": "rbac_group_member",
  "user_id": "user_01WxYzAbCdEfGhJkMnPqRsTu"
}
```

The sample reply shows five fields: the timestamp `created_at`, an `email` address, the `rbac_group_id`, the `type` value `"rbac_group_member"`, and the `user_id`. Compare the last ID with the one you sent to confirm that the intended User was added.